"I shut that down five minutes ago. Why is it running?" asks an operator at a coffee subscription company. She is preparing to restore the database behind the agents that plan shipments, and the cluster's configuration lives in a repository that Argo CD applies automatically.

Automated sync explains the symptom. When Argo CD or a similar tool manages a self-hosted Claude Managed Agents deployment, its sync can undo manual changes and restart what was stopped. That matters during a restore, because the restore undoes pauses made after the backup, and sandboxes must not start until those pauses are repeated.

She turns off the tool's automated sync before the restore, and then stops workers, applications and whatever starts sandboxes. Sync stays off until two conditions both hold: everything runs again, and the tool's source matches what she deployed.